When the Anthropic Go SDK sends a parsed variant where you expected your stored JSON, the likely cause is an `UnmarshalJSON` call on a union value. A variant filled by that call takes precedence over attached raw JSON. This matters when restoring one `MessageParam` or one `ToolUnionParam`, since each is itself a union. Leave the value unfilled and make a single call to `param.SetJSON`, which needs SDK v1.20.0 or later:

```go
var msg anthropic.MessageParam
param.SetJSON(b, &msg) // b is the raw JSON; no UnmarshalJSON call
```